A developer of a bookkeeping-reconciliation agent turned down how hard the working model tries, and afterward the logs showed fewer requests for a second opinion. The agent uses the advisor tool (beta, type `advisor_20260301`) on the Claude Messages API: a faster executor model carries out the task and may consult a higher-intelligence advisor model for a plan or course correction.

The two settings interact. A lower effort setting can lead the executor to call the advisor less frequently, so a change in effort may also change how much guidance the agent receives. The way to choose is by measurement. The developer should run several effort levels on the actual executor and advisor models and on real reconciliation tasks, testing each level once with the advisor tool present and once without it, then compare the outcomes.